**Q: Size limits for files uploaded to Claude?**

The Claude Files API, which stores uploads so that Messages API requests can reference them by `file_id`, has two size limits. A single file can be at most 500 MB. Total storage is capped at 1 TB, and that cap applies per organization.

In the Anthropic Python SDK (0.124.0 or later), the object returned by `client.files.upload` reports the file's size as `size_bytes`. If you are approaching the 1 TB total, you can remove files that you no longer need with `client.files.delete`, passing the file ID.